**`requests` and `server_tool_use` in the Claude for Government Analytics API**

`requests` is a field in rows from the Claude for Government Analytics API, a beta HTTP API for an organization's token usage and estimated cost. It counts the requests that reached Claude. That count includes requests that were canceled and requests that ended in an error. Usage rows also carry a `server_tool_use` object, in which `web_search_requests` is `0`, as in this excerpt:

```json
"server_tool_use": {
  "web_search_requests": 0
},
"requests": 124
```